**What exactly goes into, and comes out of, a rubric-based grading call in a Claude eval?**

The method is called a model-graded pointwise rubric, and it is a second Claude call made after your app has answered. Three things go in: the test case's input, a single output from the app, and the rubric that lists your quality criteria. Two things come back: a score and a short explanation of it.

Use it for open-ended outputs, such as summaries, explanations and drafted emails, where many answers could be fine but you can still say clearly what a good one does. An app that explains error messages to beginners is an example: no reference text is the one correct explanation, yet the criteria can be written down.